# Incident Review: Half-Written Product Descriptions in a Catalog Tool

**What happened.** An internal web tool generated product descriptions with the Claude API's TypeScript SDK and the model `claude-opus-5-6`. Some descriptions were saved although they ended mid-sentence, and editors said the preview pane stuttered while text arrived.

**The code at fault.** The team had written its own signal for completion:

```typescript
const text = await new Promise<string>((resolve) => {
  let collected = "";
  let timer: ReturnType<typeof setTimeout>;
  stream.on("text", (delta) => {
    collected += delta;
    clearTimeout(timer);
    timer = setTimeout(() => resolve(collected), 2000);
  });
});
```

**Cause 1: silence was taken for success.** A Claude API stream can be interrupted, and the application is then left with incomplete content. The wrapper resolved after two quiet seconds whether the reply had finished or not, so fragments were stored as final copy.

**Cause 2: the wrapper duplicated SDK work.** Putting `.on()` events inside `new Promise()` is a pattern to avoid. The stream's `finalMessage()` method already handles completion, error and abort states internally, and it provides the complete `Anthropic.Message` object even though the response was streamed.

**Cause 3: one render per fragment.** The preview updated the DOM for every piece of text. A web UI can hold a few tokens in a buffer before rendering, which avoids excessive DOM updates. A terminal program has the opposite aim and calls `process.stdout.write()` so that output shows immediately.

**Changes made.** The promise wrapper was deleted. Text shown in the preview is now labeled a draft, and saving happens only from the result of this line:

```typescript
const message = await stream.finalMessage();
```

The browser code now collects several fragments and appends them to the pane in one update.